A network map for a media company plots the origin of each Claude event by IP address. Several memory-related events all show `0.0.0.0`, and the developer plans to label them "done by Anthropic." That label would be a guess.

In the Compliance API Activity Feed, the record of activity across an organization, four memory activity types can carry this value: `platform_memory_store_created`, `platform_memory_created`, `platform_memory_updated` and `platform_memory_deleted`. On those activities, an `ip_address` of `0.0.0.0` means that no client address was recorded. It does not reveal whether the user or Anthropic performed the action.

The map should treat `0.0.0.0` on these four types as an absent address. A label such as "address not recorded" fits, and the events should be left out of any logic that infers who acted from the IP address.